**Our wrapper always sends `budget_tokens`. Is that still the right way?**

*Our internal library hardcodes `thinking: {type: "enabled", budget_tokens: N}` on every Claude API call, since that's how thinking has always been switched on. We're about to bump model versions. Anything to fix?*

Yes, that shape is for older models. Opus 4.6+, Sonnet 4.6+, Fable and Mythos 5/5.1/5.2 use adaptive thinking, written as `thinking: {type: "adaptive"}`. In the Anthropic Python SDK the argument looks like this:

```python
thinking={"type": "adaptive"}
```

Three models enforce the change strictly. Claude Opus 5.6, Claude Sonnet 5.6 and Claude Opus 5.5 accept no setting other than adaptive, so a request containing `budget_tokens` comes back as a 400 error. Have the wrapper choose by model: `enabled` with `budget_tokens` for older models, and `adaptive` for the families listed above.